**Writing room for younger and older students: a comparison**

Anthropic's `k12-lesson-differentiation` skill (GitHub repository anthropics/k12-teacher-skills) has Claude build tiered worksheets as printable Design pages, which are fixed US-Letter pages that students write on. Four of its sizing rules change with the students' age.

**Answer spaces.** A 2nd grader's answer needs close to three inches. For a 10th grader, the minimum is an inch and a half. At either grade the space is plain white room beneath the prompt, with no fill, no rounded corners and no border of any weight.

**Blanks inside sentences.** The skill counts a blank as writing space for students, not as a placeholder, so its length matches the words that go there. One word gets about 2 inches and a phrase gets the rest of the line. Younger students get longer blanks.

**Rows people write in.** A student's cell is about an inch and a half tall, rising to as much as two inches for the youngest students. Whatever the grade, Claude is told to set a height on every row someone writes in, because a row left to size itself around empty cells collapses to almost nothing.

**Handwriting lines.** In K–5, lines appear under full-sentence answers by default. From grade 6 up, they appear under full-sentence answers when the teacher asks for them. Other kinds of answers get no lines at any grade, and lines that are drawn must all be the same distance apart.

Math is treated by the kind of answer expected. Students do their math work in open space, but a math task whose answer is a written response follows the regular rules for handwriting lines.